Auto mode in Claude Code has a built-in rule on scheduled-task prompts. Before version 2.1.316, a user could lose that rule by writing an allow list that left out `"$defaults"`. The release of October 31, 2026 ended this, so the rule stays in place even when `autoMode.allow` omits `"$defaults"`.